Default effort is the value that the effort parameter takes on the Claude API when a request does not set it, and it varies by model. Claude Opus 4.6 and Claude Fable 5.2 default to `high`. Claude Opus 5.6, Claude Sonnet 5.6, and Claude Haiku 5.5 default to `medium`. Effort is the setting that steers adaptive thinking, in which the model decides how much to think.